`trace.set_tracer_provider(provider)`, from the Python `opentelemetry` package, registers the tracer provider used when tracing Anthropic Python SDK calls. A tracer provider is the OpenTelemetry object that span processors and exporters are attached to. Order matters: run the registration before the first Claude API call that should be traced.

```python
from anthropic import Anthropic
from opentelemetry import trace
from opentelemetry.sdk.trace import TracerProvider
from opentelemetry.sdk.trace.export import ConsoleSpanExporter, SimpleSpanProcessor

provider = TracerProvider()
provider.add_span_processor(SimpleSpanProcessor(ConsoleSpanExporter()))
trace.set_tracer_provider(provider)  # before the first traced call

client = Anthropic()
```